A front-end developer named Priya had been shrinking every screenshot by hand before attaching it to her Claude Code session, assuming that big images would break things. One afternoon she skipped the step for a dozen mockups. Eleven went through, and one came back with a message starting `Unable to resize image`.

Her habit was mostly unnecessary. Claude Code normally resizes large attached images automatically before it sends them to the API. The `Unable to resize image` error appears when Claude Code couldn't decode a file or couldn't downscale it to fit within the API limits, and the rest of the message says what went wrong.

Priya's error named `2576x2576px`, while a colleague remembered seeing `2000x2000px`. Both are real, because the pixel limit named in the error can differ. She worked from the figure in her own message.